Understanding where various AI systems are capable and where they fall short is a skill with its own name in Claude Academy's AI Fluency Framework Foundations course. It applies across different AI systems rather than to a single one, and it includes limitations as well as strengths. The course calls this knowledge Platform Awareness and lists it as one of the three components of Delegation, the first core competency of AI Fluency.